# Change review: "Fix a write error by granting admin consent"

**Environment.** Claude Desktop on 3P with the Anthropic-hosted remote Microsoft 365 connector. Write scopes (Microsoft Graph permissions such as `Mail.Send`) are granted to specific users only.

**Proposed change**

> One user's write action failed with a permission error that points to admin consent. Plan: open **M365 MCP Server for Claude** > **Permissions** and select **Grant admin consent for {your organization}**.

**Review: rejected.** That button, like the admin consent link, approves the write scopes for every user and would erase the per-user limit, whatever the error suggests. Add the missing scope to this user's grant.

**Author's follow-up**

> The button was already used last week to approve a permission that Anthropic added.

**Reviewer.** Then the tenant-wide write scopes need revoking again, as they do after any such use. Assign someone with the Application Administrator or Cloud Application Administrator role in Microsoft Entra, and attach this plan:

1. Go to **Enterprise applications** in the Microsoft Entra admin center, clear the application type filter, and open **M365 MCP Server for Claude**.
2. Open **Permissions** > **Admin consent** to see the approvals that cover the whole tenant.
3. For every write scope listed under Microsoft Graph, select the scope, **…**, and **Revoke permission**, then confirm.
4. If user consent is allowed in this tenant, require assignment on the connector app, which leaves approval of its permissions to administrators alone.

**Impact to record.** Revoking a write scope for the tenant turns off the matching write actions for two audiences: remote connector users in Claude Desktop and claude.ai users in the same tenant.